Suppose an interactive Claude Sonnet 5.5 session runs at `low` effort and the user brings one difficult question. The application can switch to `high` ahead of that question, but the level won't revert by itself: all subsequent turns stay at `high` until a new change arrives. A second change, to `low`, belongs after Claude's answer. The mechanism for both switches is per-message effort, a beta feature that works only with adaptive thinking.